**I thought the GoDaddy plugin for Claude had just one tool for putting products into collections, and nothing for product media. Have I got that right?**

No, on both points. Two of the GoDaddy plugin's tool names link products with collections: `add_store_collection_products` and `add_store_product_to_collections`. Media is handled by a tool named `add_store_product_media`. A fourth tool for adding to a store catalog, `add_store_variant_attribute_values`, concerns the attribute values of variants. All four appear in the tool list on the plugin's page in the Claude marketplace.